**Questions developers ask about the two AWS routes to Claude**

*Are Claude Platform on AWS and Amazon Bedrock the same thing?*
No. Claude Platform on AWS is operated by Anthropic and has same-day parity with the first-party Claude API. Amazon Bedrock is a separate provider platform with its own feature coverage.

*Can I submit Message Batches or call the Models API on either one?*
Only on Claude Platform on AWS, where both are generally available (GA), as they are on the Claude API. Bedrock supports neither, and the same is true of Google Cloud Vertex AI and Microsoft Foundry. The `inference_geo` parameter for data residency is GA on the same two platforms only. The advisor tool also reaches just those two, in beta.

*What about code execution and uploaded files?*
Code execution, Agent Skills in the Messages API, programmatic tool calling and the Files API are GA on Claude Platform on AWS and unsupported on Bedrock. Vertex AI lacks them too. Foundry offers them on Hosted on Anthropic deployments, while Hosted on Azure deployments answer with a 400.

*Does the MCP connector work?*
It is in beta on Claude Platform on AWS, the Claude API and Foundry. Bedrock and Vertex AI do not support it.

*And message threads?*
The beta `message-threads-2026-08-12` has the same reach as the MCP connector: the Claude API, Claude Platform on AWS and Foundry, but not Bedrock or Vertex AI. Combining server-side `fallbacks` with a thread is documented for the Claude API only, so Claude Platform on AWS has no documented support for that pairing.

*Is Managed Agents available on both AWS routes?*
Yes, in beta on both and on the Claude API. The Bedrock version uses a different SDK client and has fewer features. Vertex AI and Foundry do not offer Managed Agents.